A `[TUNE]` tag in a `/claude-api hillclimb` final report marks a judgment call: the change improved the eval score, but the owner of the Claude-powered app could reasonably decline it. Its counterpart, `[REQUIRED]`, marks a fix for something broken, such as a parameter that errors on the target model. Every change currently applied to the codebase carries one of the two tags, along with its one-sentence "why" taken from `change.md`, the note written for each round. The tags allow the diff to be accepted selectively.